**On AWS, but not on Bedrock**

"We're on AWS, so install the Bedrock library," a teammate suggests to the developer of a veterinary appointment reminder service. The signup confirmation, however, names Claude Platform on AWS, and it never mentions Bedrock.

Claude Platform on AWS has its own package in the Anthropic TypeScript SDK family:

```bash
npm install @anthropic-ai/aws-sdk
```

It provides the `AnthropicAws` client, which is available in beta. The developer supplies a workspace ID in one of two ways: pass `workspaceId` to the `AnthropicAws` constructor, or set the `ANTHROPIC_AWS_WORKSPACE_ID` environment variable. The variable suits a reminder service whose staging and live deployments already differ only in their environment.

The teammate's suggestion, `@anthropic-ai/bedrock-sdk`, is for Amazon Bedrock and provides different clients, `AnthropicBedrockMantle` and `AnthropicBedrock`.